**No Connect tokens section on the tunnel's page?**

You open an MCP tunnel's page in claude.ai, planning to add a second cluster or host in Claude Enterprise, and find that the **Connect tokens** section is absent. Seeing a **Beta** badge or **Beta token** there points to the same conclusion. Hold off on the additional install and go through the "Upgrading from research preview" guidance, because what you have is a research preview tunnel.